To post into a Zoom channel under a real user's name, an integration needs two steps: get an access token through OAuth, then make one HTTP request carrying that token as a bearer credential. The JSON body names the text in `message` and the channel ID in `to_channel`, and the sample reply returns an `id` plus a `date_time`. This is the Team Chat API call `POST https://api.zoom.us/v2/chat/users/me/messages`, as shown by `build-zoom-team-chat-app`, a skill of the partner-built Zoom plugin in Anthropic's knowledge-work-plugins repository.

```javascript
await fetch('https://api.zoom.us/v2/chat/users/me/messages', {
  method: 'POST',
  headers: {
    'Authorization': `Bearer ${accessToken}`,
    'Content-Type': 'application/json'
  },
  body: JSON.stringify({
    message: 'Hello from CI/CD pipeline!',
    to_channel: 'CHANNEL_ID'
  })
});
```